# One work item, start to finish: what each stage reveals

In a self-hosted environment for Claude Managed Agents (beta), Anthropic runs the agent loop and queues work items, and a worker on your infrastructure claims them and executes tools. Each stage leaves different evidence.

**Queued.** The environment's queue is visible through `client.beta.environments.work.stats(environment_id)` or `ant beta:environments:work stats`. The result has type `work_queue_stats` and four fields: `depth`, `pending`, `oldest_queued_at` and `workers_polling`. Query it with the API key from a machine other than the worker host, because an organization-scoped key on that host is exposed to agent tool calls.

**Claimed.** The SDK worker mounts any attached memory stores. If one can't be mounted, the worker fails the item and no error event appears. The session rests in `idle` with stop reason `requires_action`. Once the host problem is corrected, `user.interrupt` re-queues the work, and the following claim retries the mount.

**Running.** Tool calls can be traced with OpenTelemetry, but the spans originate in the worker's process. The Python, TypeScript and Go SDK environment workers produce them; the API produces none for tools that your sandbox runs. The item appears as a single `anthropic.environment.work` span with the tool spans beneath it. Two conditions apply: a tracer provider is registered in the worker process, and the sandbox has a network path to the tracing backend.

**Stopped by an operator.** `client.beta.environments.work.stop(work_id, environment_id=)` halts that one item, and `work.state` comes back. It takes both IDs, authenticates with `x-api-key`, and, like `stats`, belongs off the worker host.